**Showing "last signed in via" details from a Claude ID token**

An account screen might display how recently and by what route a person authenticated to Claude. Signing in with Claude (beta) supplies both in the sign-in's ID token. The moment comes from `auth_time`. The route is a single-value array: `fed` for single sign-on, Microsoft, Apple, or Google, and `otp` for an organization invite link, emailed sign-in link, or sign-in code. For other methods the array is missing altogether. Its claim name is `amr`.